`/v1/organizations/users/{user_id}` addresses a single member of a Claude Enterprise (claude.ai) organization in the Admin API, and the HTTP method selects what happens:

```
GET    /v1/organizations/users/{user_id}   read the member
POST   /v1/organizations/users/{user_id}   change the role
DELETE /v1/organizations/users/{user_id}   remove the member
```

Listing members or finding one by email uses `GET /v1/organizations/users`. The API assigns only the `user` and `managed` roles, and members who hold `owner`, `membership_admin` or `primary_owner` cannot be modified or removed through it.